Knowing what each system runs and who its owner is forms one exercise in an Anthropic workshop for security practitioners and leaders. Attendees work with Claude to capture both details in a systems inventory, which they take away in a started state. The exercise is titled "Know what you have" and belongs to "Cyber at the Frontier, Level 1: Defend at the Speed of AI."